**Allowlist or blocklist for the built-in browser: which does Claude Desktop on 3P support?**

Both, chosen with `builtinBrowserDefaultDomainPolicy` in Claude Desktop on third-party (3P). Leave it unset or use `allow`, and Claude can open any site that isn't in `builtinBrowserBlockedDomains`, a list such as `["example.com", "*.example.org"]`. Use `block`, and Claude can open only what `builtinBrowserAllowedDomains` lists. In version 19.9903.0 and later, a site on both lists stays blocked under `block`. Two things sit outside your lists. A site that Anthropic's site safety check blocks remains closed to Claude under either value, even when you allow it. And neither the policy nor its lists apply to `localhost` or other loopback addresses.